A developer at a logistics company needs to audit the service accounts in her Anthropic organization from her laptop. Her Admin API key is rejected, because the service account endpoints of the Admin API (the organization management API under `/v1/organizations/*`) require an OAuth token with the `org:admin` scope.

For hands-on work like this, she gets the token by logging in interactively with the `ant` CLI under a dedicated profile:

```bash
ant profile list   # note the active profile, marked *
ant auth login --profile admin --scope "org:admin" --base-url https://api.anthropic.com
```

The `--profile admin` flag matters because a separate profile keeps her routine commands from running with elevated access. Noting the active profile first lets her switch back to it with `ant profile activate` when the audit is done. The resulting token covers nearly all Admin API endpoints of a Console organization, including the OAuth-only ones.